An example file and an uncertainty flag are two ways to improve a forecast draft from Claude. Drop an example you like into the working folder, the folder Claude reads from and writes to, and Claude matches your structure and voice. Add this phrase to the prompt as well:

```
flag anything you're not confident about
```

Claude's flags then tell you where to look first when you review the draft.